**Allow "Always allow" for connector tools** is the Team and Enterprise organization setting that controls whether members can skip per-task approval for write-capable connector tools in Claude Cowork. Read-only tools are exempt from it on one condition: the connector must annotate them as read-only. Most custom connectors don't annotate their tools, which means that every tool on those connectors is gated by the setting.